**Must I repeat my structured outputs format in each `fallbacks` entry?**

Usually not: in server-side fallback on the Claude API, the format carries over to the fallback attempt unless the entry clears it. What clears it depends on the beta header.

With `server-side-fallback-2026-07-01`, only an explicit `null` does, on either `output_config` or `format`:

```json
{"model": "<fallback-model-id>", "output_config": {"format": null}}
```

With `server-side-fallback-2026-06-01`, an entry's `output_config` that lacks `format` clears it. On that beta, an entry that sets only effort inside `output_config` removes the format, so repeat `format` there if you need it. Entries with no `output_config` keep the request's format under both betas.